The `/model` picker in Claude Code started honoring `ANTHROPIC_DEFAULT_*_MODEL_NAME` and the matching `_DESCRIPTION` overrides in version 2.1.118 (April 23, 2026). The change applied when Claude Code was used with a custom gateway set through `ANTHROPIC_BASE_URL`. In that setup, the picker used the overridden model names and descriptions.